A travel-research assistant running on Claude Haiku 4.5 browses pages and answers questions about destinations. Its developer copied a prompt from a colleague's coding agent, one that pushes the model to check with a stronger model more often, and answer accuracy slipped afterward.

The copied text was Anthropic's alternative Haiku system prompt for the advisor tool, the beta feature that lets an executor model consult a higher-intelligence advisor model mid-generation. That block is meant for predominantly coding or write-task workloads.

Anthropic measured a downside on browsing work. On an internal browse-comprehension benchmark (n = 1,266), a close variant of the block lost roughly 4 percentage points of accuracy against the tool's built-in default. The developer should remove it from the travel assistant. Under the default guidance, Haiku 4.5 keeps an appropriately low call rate for lookups, and research tasks typically need no additional prompting.